**Why a new chat in a Claude project lacks context from another chat**

Suppose a user works out a decision with Claude in one conversation inside a project, then opens a different conversation in that project and expects the same context to be there. Separate chats within a Claude project do not share context with each other. To make the information available in all of the project's chats, the user adds it to the project knowledge base, the project's store of uploaded reference content.